Keeping a lasting copy of Claude Enterprise content depends on exporting it before any deletion happens. Once a user deletes chat content in claude.ai, once a retention policy removes content, once a cloud-run remote session is deleted, or once an API call hard-deletes content, that material is gone for retrieval purposes. This limit belongs to Anthropic's Compliance API, which can return chats, files, and session transcripts that are still retained but offers no recovery for any of those four deletion paths.